**Q: Old beta MCP tunnel runs on Docker Compose. Is `docker compose down` all I need to stop it?**

There's one more step. For a Claude Enterprise tunnel marked "This is a beta tunnel," first run this in the old install's directory:

```bash
docker compose down
```

Then remove that install's renewal job from the host's schedule. The directory matters: a removal command run in the directory of the replacement install, `mcp-tunnel-3`, acts on the new install.

Repeat both actions for each install of the old tunnel. This step comes after members have connected to the new connectors and the old connectors are removed, and before the old tunnel is archived.